# How to Move a Claude API Workload Off a Deprecated Model

Deprecated is the lifecycle state in which a Claude model still works but is no longer recommended. Such models are likely to be less reliable than active (fully supported) ones, which is a reason to migrate early. These steps use Claude Opus 4.5 on the Claude API.

1. **Confirm the deadline.** `claude-opus-4-5-20251101` was deprecated on November 23, 2026 and retires on January 22, 2027. The other deprecated model, `claude-mythos-preview`, has been deprecated since June 9, 2026 with a retirement date yet to be announced.

2. **Locate the remaining traffic.** In Claude Console, go to the Usage page (platform.claude.com/spending/api-usage) and click **Export**. The CSV you download lists usage by API key and model, so you can prioritize the updates.

3. **Choose a target.** Use the recommended replacement or another active model. For Claude Opus 4.5, the recommended replacements are `claude-opus-5-6` or `claude-opus-5-5`. Their tentative retirement dates are not sooner than December 21, 2027 and September 22, 2027, respectively. The other active Opus models are `claude-opus-5` (not sooner than July 24, 2027), `claude-opus-4-8` (May 28, 2027), `claude-opus-4-7` (April 16, 2027), and `claude-opus-4-6` (February 5, 2027).

4. **Test well ahead of the date.** Run your application thoroughly on the new model to measure how it performs on your tasks.

5. **Switch all usage.** Update the code as soon as possible, and finish before the retirement date. Anthropic's support team can help with migration questions.